The fastest of four turns in one recorded conversation with `claude-sonnet-4-5` was the only turn without a cache read: 5.79 seconds for a 22-token answer. The three turns that read their prompt from the cache needed 8.29, 10.14 and 9.53 seconds, with much longer answers of 247, 293 and 300 output tokens. These timings come from the Claude Cookbook, dated August 14, 2024. Total request time includes generating the answer, a stage that Claude API prompt caching leaves unchanged.